**Briefing: PowerShell encoding in anthropics/financial-services**

*The rule.* The CLAUDE.md of the GitHub repository anthropics/financial-services tells contributors to keep `.ps1` files, which are PowerShell scripts, pure ASCII. In practice that means typing `--` where an em dash (`—`) might otherwise go.

*The cause.* According to that file, Windows PowerShell 5.1 is "still the default shell on managed Windows". When a `.ps1` file has no byte order mark (BOM), PowerShell 5.1 decodes it with the machine's ANSI code page and not with UTF-8. An em dash or a curly quote then turns into mojibake, meaning wrongly decoded characters. The mojibake can contain a literal `"`, which terminates a string, and the whole script fails to parse.

*Why it is easy to miss.* CLAUDE.md calls the problem "invisible on macOS and fatal on Windows".

*The gate.* `check.py` enforces the rule, and contributors are told to run it before committing:

```
python3 scripts/check.py
```

It rejects non-ASCII bytes in any `.ps1` that lacks a UTF-8 BOM. The same run lints every manifest, verifies that `system.file`, `skills.path` and `callable_agents.manifest` references resolve, and fails if a bundled `agent-plugins/<slug>/skills/` copy no longer matches its counterpart in `vertical-plugins/`.

*Where the tooling sits.* The checker is one of several files in `scripts/`, alongside `deploy-managed-agent.sh`, `validate.py`, `orchestrate.py` and `sync-agent-skills.py`. The repository also has a `claude-for-msft-365-install/` directory, which contains admin tooling for the Microsoft 365 add-in and is kept separate from the financial services (FSI) plugins.